Saying how many items you want is a prompting practice for Claude Cowork. In an account health prompt, a phrase like "two actions I should take this week" sets the count. The output then stays limited to what you will actually do before Friday, rather than growing into a backlog of everything that could help the account.